Raphael Allstadt, co-founder and CEO of the meeting intelligence company tl;dv, described in a Claude case study what changed when tl;dv incorporated Claude. At first, he said, the platform made meetings more efficient by automating follow-up resources. With Claude, tl;dv could synthesize insights across multiple meetings and deliver actionable recommendations to customers. He said the platform evolved "from a meeting recap tool to a powerful intelligence engine."